**What a Claude for Manufacturing proposal block contains**

A proposal block, the Claude for Manufacturing artifact component for a correction that awaits approval, states four things. It says what was found, what the fix would do, how many records the fix affects, and what it would change those records to. The requirement comes from the plugin's shared style file, `shared/artifact-style.md`, and covers any correction that a skill proposes but will not apply until the user says yes.